"I know our Rystad Energy subscription has this somewhere, but I can't tell which dataset holds it," says a new hire on a utility's planning team. He also worries that a bare number, with no units or scope attached, will be useless in his memo.

The Rystad Energy - Ask Data plugin for Claude addresses both worries. Rystad's data comes in product datasets called cubes, UCube and PowerCube among them, and the plugin finds which of the cubes in his subscription can answer the question he asks. It then queries a cube for that specific question and returns the figures together with the dimensions, units and filters that were used. With those details beside the numbers, he can see what was measured and how the data was narrowed before he cites it.